Custom roles in Claude Enterprise (claude.ai) are roles specific to one organization, and the Admin API exposes them as a read-only catalog. Its custom-role endpoints report which roles the organization has and which permissions each one grants. A role is either defined in claude.ai organization settings or provisioned by Anthropic, and the API does not modify either kind. Claude Console (Claude Platform) organizations do not have these endpoints.